# What the project-artifact Skill Prescribes and What It Rules Out

The project-artifact plugin from Anthropic's `claude-plugins-official` repository produces status pages, and for software projects it tracks pull requests (PRs) as workstreams. Several of its instructions to Claude pair a preferred practice with one to avoid.

| Situation | Prescribed | Ruled out |
|---|---|---|
| A PR matches no workstream with confidence | A catch-all row that notes the basis | Filing it under a guessed workstream |
| An advisory bot's check fails | A mention only if action is needed | Treating it as a blocker |
| A design doc or spec exists | A summary and a link | Replacing the doc |

**Mapping.** Confident matches come from the tracker's milestones and from the project's conventions for branches or PR titles. A branch such as `<user>/abc-12-...` is one example, and `(ABC-12)` in a title is another.

**CI.** What gates a PR is the output of the required-checks command:

```bash
gh pr checks <n> --repo <repo> --required
```

**Documents and flags.** When the design doc is itself a `claude.ai/code/artifact/...` page, Claude reads it using WebFetch. For a change that ships behind a build flag, Claude finds the flag in the repo's feature-flag system, and the status banner is where it is shown.

**Two kinds of check.** A heavyweight project, for instance a migration with strict invariants, has the option of retitling "Success criteria" as "Requirements" and dividing must-haves from nice-to-haves. Each entry is given a falsifiable check, of either kind:

- Static: "this diff is empty"
- Dynamic: "run X with the flag on, observe Y stays flat"

This retitling is optional, and a project that has no need of it skips it.